Snowfall archives for a ski resort's planning tool download slowly. The tool had just put "Job 7: 6 of 20 seasons fetched so far" into the last `user` message when the planner cancelled, before Claude had responded.

Adding a second block for that call won't work, because a Claude API message holds only one result per tool call. When no Claude response follows an async call's last result in `messages`, the `failed` result takes that block's place. Here the block is a progress update, a `running` result that carries interim output, so its text has to move into the replacement or it is lost:

```json
{
  "type": "tool_result",
  "tool_use_id": "toolu_01",
  "content": "Job 7: 6 of 20 seasons fetched. This tool call was stopped before it finished. Its outcome is unknown.",
  "status": "failed"
}
```

Had Claude already responded after the update, the tool would add the `failed` result to `messages` normally.